**Deciding roles for a twelve-person team**

The tech lead of a language-learning app is drawing up a list of who gets which role on the team's self-hosted Claude Managed Agents server. She needs to review everyone's agents herself, and she wonders what the others will see in the browser.

In the server's console, its built-in webpage, a person's role determines what is shown, as it does in the API. Administrators see everything on the server, so that role fits her review work.

People with the `developer` or `user` role see every environment. For five other kinds of resource (agents, sessions, vaults, memory stores, and skills), they see only what they created under their own sign-in. A developer looking for a teammate's skill or memory store therefore won't find it in the console.